**Claude Opus 4.5 fires my search skill even for trivial questions. Should I add a stern rule telling it to stop?**

Check for stern language that's already there first. Claude Opus 4.5 and Claude Opus 4.6 are more responsive to the system prompt than previous models. If your prompt was written to fix undertriggering (a model using tools or skills too rarely), that same wording may now cause overtriggering, where they get used too often. The fix is to soften the aggressive phrasing. A line like this one is the typical culprit:

```text
CRITICAL: You MUST use this tool when...
```

Rewrite it in an ordinary tone:

```text
Use this tool when...
```